Before he adds any tool to his setup, Dmitri, a build engineer at a logistics company, likes to know what pieces it contains. A colleague has recommended a plugin that draws Git history next to the Claude chat, and Dmitri wants an inventory of what comes with it.

The plugin is Branchline, and its page in the Claude marketplace, at claude.com/marketplace/plugins/branchline, has a part headed "What's included." That part lists a single component: `register.tsx`, labeled as a Hook. Dmitri's inventory therefore has one line, with the file name `register.tsx` and the component type hook. The same listing describes what Branchline offers as a whole: a live branch graph with tags and HEAD, each branch's standing against main, and the merged branches that can go.